Priya runs operations tooling for a mid-sized logistics firm, and a colleague has told her that the workflow platform her team uses now appears somewhere in Claude's catalog of add-ons. She wants to confirm that before raising it at the next planning meeting.

The entry she is looking for is Tines, which is listed as a plugin in the Claude marketplace on claude.com, at https://claude.com/marketplace/plugins/tines. Its tagline reads "Securely deploy servers in a matter of seconds in Tines". That wording is the listing's own claim about speed and security. The page also offers an "Add to Claude" option, which opens in a new tab. Priya can bring the address and the tagline to her meeting, and anyone who wants the plugin can start from that option.